**Searching Outlook, Teams, SharePoint, and OneDrive from Claude**

Someone who wants Claude to find an email in Outlook, a conversation in Teams, or a file kept in SharePoint or OneDrive should use the Microsoft 365 connector. No particular subscription tier is needed, since it is included on the Free, Pro, Max, Ultra, Team, and Enterprise plans. People attach Microsoft 365 to their own Claude accounts, and those with work or school accounts can do so only after their administrators complete the tenant setup.